A product owner asks Claude about a discussion in one of her Teams channels and gets a 403 "Missing scope" error. She disconnects and reconnects Microsoft 365 twice, with no change.

Her tenant consented to the Microsoft 365 connector for Claude before the Team.ReadBasic.All permission was added. Claude needs that permission to list the teams a user belongs to, and Teams tools that rely on it return this error without it. Reconnecting cannot help: once a tenant has approved the connector, connecting through Claude no longer shows the consent screen, so the new permission is never added.

A Microsoft Entra Global Administrator fixes it by repeating the manual admin consent steps in Microsoft Entra ID. This grants the connector's full current permission set, including write permissions, so any write permissions that were revoked on purpose must be revoked again afterward.